Estimating the work for a farm-management agent, a developer needs to know which capabilities his team must run themselves. The agent should read soil sensors, edit planting plans stored as files, and search the web for seed prices.

Tools in the Claude API differ primarily by where the code runs, and each one falls into one of three buckets that sets the application's responsibility.

The sensor reader is a user-defined tool, which is client-executed: his team writes the schema, runs the code and returns results. File editing fits `text_editor`, an Anthropic-schema tool, also client-executed: Anthropic publishes the schema and the application handles execution. Price lookups fit `web_search`, a server-executed tool: Anthropic runs the code once the tool is enabled in the request.